A search across a company's tools does not always go cleanly: the question may have several meanings, nothing may match, or some tools may fail while others answer. Ambiguous queries, no results, and partial results from failed sources are the three edge cases for which Anthropic wrote explicit handling in the search skill of the enterprise-search plugin. This skill runs one query over all connected tools and is published on GitHub in the repository anthropics/knowledge-work-plugins.